Phase 7 of the agent implementation workflow in Anthropic's guide "Zero Trust for AI Agents" is titled "Safeguard agent memory." It deals with stopping attackers from corrupting an agent's context or extracting sensitive information from its memory stores. The guide points out that memory poisoning differs from an attack on a single session because it persists across interactions and keeps influencing agent behavior long after the initial compromise. Effective protection, it says, has three parts: isolation between users and sessions, integrity verification of stored content, and policies on how long sensitive context persists.